One schema can cover both a failed request, which lists its problems, and a successful one, which has none. When Claude writes such a response body through structured outputs (JSON that follows a schema sent with the request), a Python developer makes the list optional in the Pydantic model and defaults it to `None`. The declaration reads `errors: list[APIError] | None = None`, used here with the Anthropic Python SDK.

```python
from pydantic import BaseModel

client = Anthropic()


class APIError(BaseModel):
    code: str
    detail: str


class APIResponse(BaseModel):
    status: str
    errors: list[APIError] | None = None


response = client.messages.parse(
    model="claude-opus-5-6",
    max_tokens=1024,
    output_format=APIResponse,
    messages=[
        {"role": "user", "content": "Write an API response: the upload finished."}
    ],
)
```